Covering Bedrock cross-region inference profiles without manual IAM patching takes four resource patterns in the fix proposed for the archived anthropics/riv2025-long-horizon-coding-agent-demo:

```typescript
resources: [
  `arn:aws:bedrock:*::foundation-model/us.anthropic.*`,
  `arn:aws:bedrock:*::foundation-model/anthropic.*`,
  `arn:aws:bedrock:*:${this.account}:inference-profile/*`,
  `arn:aws:bedrock:*::foundation-model/*`,
],
```

On these ARNs, an `iam.PolicyStatement` with effect `iam.Effect.ALLOW` grants both `bedrock:InvokeModel` and `bedrock:InvokeModelWithResponseStream`. The statement is described as a needed change rather than existing code. LEARNINGS.md, the project's deployment notes, assigns it to the CDK stack file `infrastructure/lib/claude-code-stack.ts`.